**Q: My MCP App in Claude uses a `BroadcastChannel` election so that older copies of my cart widget disable themselves. Sometimes the tool result is slow to reach the widget, and it never announces itself in the meantime. Can I stop it from waiting?**

Yes. In the basic pattern, the `toolresult` listener of the `App` class from `@modelcontextprotocol/ext-apps` waits for the event, reads the server's election key (the `createdAt` and `seq` pair in `structuredContent`), and only then announces on the channel. To let the widget join the election when that event is slow, replace the listener with one that resolves a promise with the server key. After `connect()`, race that promise against a short timeout, such as 1000 ms, and announce when the race settles. If the timeout wins and you use `Date.now()` as the key, never compare that client value against a server key.